**Reading `.model` and `.stop_reason` with jq after a fallback-enabled call**

`.model` in a Claude Messages API response identifies the model that produced the message, which matters when the request used the beta `fallbacks` parameter and a backup such as `claude-opus-4-8` may have replaced `claude-fable-5-2`. `.stop_reason` tells whether the rescue succeeded. A fallback model is able to refuse too, so `"refusal"` on the final response signals that the entire chain declined.

```bash
echo "$response" | jq -r '.model'
echo "$response" | jq -r '.stop_reason'
```